**Q: We run Claude Code through a cloud provider, and Code Mode says it only works with the Anthropic API. So cloud users are simply locked out?**

Not necessarily. The fix for `it only works directly with the Anthropic API` or `it only works with the Anthropic API` depends on whether a gateway is involved.

With a cloud provider and no gateway, update Claude Code to v2.1.331 or later, then start a new session. Code Mode, the experimental feature that lets Claude make tool calls from JavaScript, still rules out some providers.

With a gateway, treat the message like `it isn't offered yet through a gateway or proxy`. Turn off Code Mode if your administrator set up the gateway, you need it, or you use Claude for Government. Otherwise, remove the gateway's settings and key and connect directly.